**Decision guide: where does the Claude user profile ID go?**

A user profile ID (`uprof_...`) links a Claude request to one of your end customers. Where you place it depends on the endpoint and platform.

| You are calling | What to do with the ID |
| --- | --- |
| Claude API, Messages | Send the `anthropic-user-profile-id` header |
| Token counting | Send the same header |
| Message Batches | Send the same header, which covers every request in the batch |
| OpenAI SDK compatibility (`/v1/chat/completions`) | Send the header; `user_profile_id` in the body is ignored |
| Amazon Bedrock | Put the ID in the request body instead of the header |
| Claude Managed Agents sessions | User profile IDs are ignored |

**Using an Anthropic SDK or the `ant` CLI?** You need not build the header yourself, because setting the profile option adds it. The option is `user_profile_id` in Python, `UserProfileID` in Go and C#, `userProfileID` in PHP, `.userProfileId()` in Java, and `--user-profile-id` on the command line.

**Batching work for several customers?** Split it up. One header labels the entire Message Batch, so a batch should contain requests for a single end customer.

**Continuing a conversation?** Keep the ID steady if it belongs to a `passthrough` profile, the type for a company that buys API access from you. Moving to or away from a `passthrough` ID partway through can cost the conversation its earlier thinking blocks.

**Moving code between the Claude API and Amazon Bedrock?** The placement changes from header to body, so that part of your client needs to be specific to the platform.